"Session join fails" is the first entry in the macOS troubleshooting guide for the Zoom Video SDK, part of the Zoom plugin for Claude in Anthropic's `knowledge-work-plugins` repository. It recommends two checks. The developer should first verify that the token is valid and look at its expiration. The second check is to confirm that the app and the backend use matching Video SDK credentials.